**Which Core Maintainer can resolve an MCP group dispute**

A Core Maintainer affiliated with the same organization as a party to a dispute cannot be the one designated to settle it when the dispute is inside a Model Context Protocol (MCP) working group or interest group. Some of these disputes also reach Core Maintainers directly, with no earlier escalation step. Both the affiliation requirement and the list of disputes that go direct come from the project's Working Groups and Interest Groups rules.